Deciding how long to use Claude each day before getting a gentle nudge takes two steps on the web or in Claude Desktop. First, open Settings > Wellbeing; the older layout has this under Settings > Time and focus. Second, pick the daily amount from the dropdowns. Those dropdowns sit under the heading Break reminders, a beta control available to Free, Pro, Max, and Ultra users.